# Flashcards: upgrading from Claude Mythos 5 to Claude Mythos 5.2

**Card 1. Who can call Claude Mythos 5.2?**
Only organizations verified through Anthropic's verification programs, of which the Cyber Verification Program is one. The model is the counterpart to Claude Fable 5.2 for those organizations.

**Card 2. What comes before editing the model ID?**
Confirmation that your organization has access to Claude Mythos 5.2. After that, `claude-mythos-5` becomes `claude-mythos-5-2`.

**Card 3. Which four changes match the upgrade from Claude Fable 5 to Claude Fable 5.2?**
1. Forced tool choice (`tool_choice` of `any` or `tool`) returns a 400 error.
2. Editing earlier turns invalidates thinking blocks, the blocks that carry the model's earlier reasoning.
3. The computer use toolset, `computer_toolset_20260801`, replaces `computer_20251124`, which gets a 400 error everywhere except Amazon Bedrock.
4. With the advisor tool (beta), the advisor must be Claude Fable 5.2 or Claude Mythos 5.2.

**Card 4. A conversation begins on Claude Mythos 5 and continues on Claude Mythos 5.2. Is the earlier reasoning kept?**
Yes. Claude Mythos 5.2 can read thinking blocks from Claude Mythos 5.

**Card 5. What happens in the opposite direction?**
Claude Mythos 5 can't read the newer model's blocks. The API removes them, and the request completes without an error.

**Card 6. What do input and output tokens cost?**
Claude Mythos 5.2 charges $8 USD per million input tokens and $40 USD per million output tokens. Claude Mythos 5 charges $10 USD and $50 USD.

**Card 7. Which of the three prices falls by the largest share?**
Prompt cache reads, from $1 USD to $0.20 USD per million tokens. That is an 80% drop, against 20% for input and for output.